**Q: I assumed that once you share a Claude chat, it stays shared for good. Can it really not be undone?**

It can be undone. Claude consumer users, meaning people on the Free, Pro and Max plans, are able to share a chat and also to unshare it. Both actions are the subject of a single article, "Share and unshare chats", which sits in the Consumers collection of the Anthropic Privacy Center at privacy.claude.com. Should you want to get rid of the conversation rather than stop sharing it, that is a different article in the same collection: "How can I delete or rename a conversation?".